# Variants and `AsAny()` in the Anthropic Go SDK

Several values that the Claude API returns can take more than one form. A content block may hold text or a tool request, and a streaming event may or may not carry new text. The Anthropic Go SDK exposes the specific form, or variant, through the `AsAny()` method, whose result works with Go's type assertions and type switches.

**Content blocks.** Each element of `message.Content` has `AsAny()`. A single assertion is enough when only text matters: `textBlock, ok := block.AsAny().(anthropic.TextBlock)`, followed by `textBlock.Text` if `ok` is true. A switch separates several variants:

```go
for _, block := range message.Content {
	switch variant := block.AsAny().(type) {
	case anthropic.TextBlock:
		println(variant.Text)
	case anthropic.ToolUseBlock:
		println(variant.Name)
	}
}
```

Once narrowed to `anthropic.ToolUseBlock`, a block offers its arguments as raw JSON through `variant.JSON.Input.Raw()`, which `json.Unmarshal` can decode into a struct after a `[]byte` conversion.

**Stream events.** The pattern nests during streaming. The event is narrowed first and its `Delta`, the incremental piece, second:

```go
switch eventVariant := event.AsAny().(type) {
case anthropic.ContentBlockDeltaEvent:
	switch deltaVariant := eventVariant.Delta.AsAny().(type) {
	case anthropic.TextDelta:
		print(deltaVariant.Text)
	}
}
```

**Accumulation.** Building a message out of a stream needs no switch at all. Declare an empty `message := anthropic.Message{}` before the loop and give it each event as it comes:

```go
err := message.Accumulate(event)
if err != nil {
	panic(err)
}
```

`Accumulate` is called on every event, whichever variant it is, and its returned error should be checked each time.